**Q: My API key env file and saved session file sit on the same box as the scheduled reviewer. What keeps the agent from reading them?**

The Claude Cookbook scheduled repository reviewer (Claude Agent SDK, Python) uses two independent layers in its companion script. The `deny_reads_outside_repo` PreToolUse hook, which denies reads resolving outside the repository, already blocks the service directory where the env and session files live. The script also adds a `disallowed_tools` rule that blocks the `Read` tool on that directory. Inside `review_options`, the function that builds `ClaudeAgentOptions` for one pass, the rule looks like this:

```python
if service_dir is not None:
    options.disallowed_tools = [f"Read(/{service_dir}/**)"]
```

The rule is set only when `service_dir` is passed. The recipe's notebook calls leave it unset, so they run without this second layer.